**Q: While reviewing a pull request I found `advisor-tool-2026-03-01` being sent with our Claude requests. I figured it pins a model version. Can you confirm?**

It doesn't select a model. That value is a beta header. On Claude Platform, beta headers open up experimental features and new model capabilities before those become part of the standard API. This particular one, `advisor-tool-2026-03-01`, is the header for the advisor tool, a beta feature that lets a faster, lower-cost executor model ask a higher-intelligence advisor model for strategic guidance partway through generation. The header is required when the advisor tool is used on the Messages API, so leave it in any request whose `tools` include the `advisor_20260301` type.